Zoom-hosted MCP (Model Context Protocol) follows a product-scoped server model, and access to it is OAuth-scoped and governed, according to the "APIs vs MCP Routing" guide in the partner-built Zoom plugin for Claude. The guide says MCP server surfaces can be scoped to products such as Meetings, Team Chat and Whiteboard. When those surfaces are available, requests should be routed by product.